**I'm mapping our data flows for a HIPAA-ready Claude API integration. So far I've only listed the prompt text as sensitive. What am I missing?**

Several places. Protected health information (PHI) includes any individually identifiable health information, and in the Claude API it typically appears in three areas:

- **Message content:** your prompts and also Claude's responses.
- **Attached files:** images and PDFs.
- **File names or metadata** associated with message content.

A list that stops at the prompt leaves out the output side and everything around attachments. A response that summarizes a patient's chart can contain PHI, and so can a scanned form or a PDF whose file name identifies the patient. Add responses, attachments, file names, and associated metadata to your map.